Files that Claude produces in its sandbox come back to the application as IDs, which are then passed to the Files API for download. Only files saved to the output directory of the Claude API's code execution tool are reported. In the Anthropic Python SDK, walk `response.content` and read two levels down:

```python
for item in response.content:
    if item.type == "bash_code_execution_tool_result":
        if item.content.type == "bash_code_execution_result":
            for output_block in item.content.content:
                print(output_block.file_id)
```

The outer block holding these IDs is `bash_code_execution_tool_result`, and its content has the type `bash_code_execution_result`.